A Playwright browser instance, a database transaction and an open file descriptor share a trait with a shopping cart: each belongs to a stateful workflow that session-based MCP (Model Context Protocol) could tie to the session. With the cart, the session held it implicitly while these calls ran in order:

```
add_item(), add_item(), checkout()
```

SEP-2567, created on 2026-03-11, groups such cases under the name application state, one of the two session-bound categories that it addresses.